Because the Model Context Protocol (MCP) is stateless in version `2026-07-28`, a server infers nothing from earlier requests and processes each one on its own. Every request therefore states the protocol version, for example `"2026-07-28"`, and the client's capabilities, for example `{"elicitation": {}}`. A client should add its own `name` and `version` too, unless configured otherwise. These values go under the keys `io.modelcontextprotocol/protocolVersion`, `io.modelcontextprotocol/clientCapabilities` and `io.modelcontextprotocol/clientInfo`, all of which sit in the `_meta` object of the request's `params`.